# Design note: missing and unrecognized values in an Inference hooks server

**Context.** Our AI security server returns allow or deny verdicts for Inference hooks, which are available only to Claude Enterprise organizations. The frames Anthropic posts can contain values that are unknown or newer than our code. This note fixes how each is handled.

**Unknown values get a stated default.**

- *Groups.* When `actor.groups` is null or missing, the user's groups aren't known, and we don't treat it as an empty list. It happens whenever `actor.id` is null, as on a connection test and many Claude Tag requests, and when Anthropic's group lookup isn't possible. A default policy covers it.
- *Client.* `source.client`, the kind of app, can be `null` or absent for any app, including a mobile one, and for connection tests, scripts, and scheduled runs. It gets a default policy too. We also don't read `"cli"` as proof that no phone is involved, because a computer session controlled from a phone can report the computer's value.
- *Block fields.* In content blocks, `type`, a `text` block's `text`, and a `tool_result` block's `content` and `is_error` are non-null. The parser accepts `null` in the others, such as `file_name` and `text` on an image's `attachment` block. `tool_info` differs: it is omitted where it doesn't apply and is never `null`.

**Unrecognized values are tolerated.**

- *Block type.* A new `type` is a forward-compatible addition that guarantees no field but `type`. We may inspect whatever else is present, and we never reject a request over the type.
- *Application.* `source.application` is parsed as an open string. We know `claude-ai`, `claude-code`, `cowork`, and `config-test` (connection tests and automatic circuit-breaker recovery checks). Any other value must not cause a rejection.
- *Client.* An unrecognized `source.client` is mapped to `null`.